Identifier first, leftover output second, fixed sentence last: that order applies when an application on the Claude Messages API cuts a slow tool call short. Take a build with job ID 31 that printed two warnings Claude hasn't seen. The text opens with the job ID, continues with those two warnings, and finishes with `This tool call was stopped before it finished. Its outcome is unknown.` Output that went out in an earlier message isn't what the middle part is for; it holds the unsent remainder. This text is the `content` of the `failed` `tool_result` that ends an async tool call early.